Pointing a connector straight at the final path avoids redirects on a Claude Enterprise MCP tunnel. Whatever the MCP server answers is handed back as is by the tunnel's proxy, so a redirect from the server comes back as a redirect. Find the path where the server ends up, keep its trailing slash if it has one, and use it in the connector URL. The symptom in the proxy's log is `request completed` carrying 301, 302, 307, or 308.